Attaching an advisor can cost more or score worse than the executor model alone. Anthropic saw a 7-point drop on Chartography, where Claude Opus 5.5 at `low` effort asked its Claude Fable 5.1 advisor for help on just 1 of 300 tasks. On GPQA Diamond, a Claude Opus 5.5 advisor was never called, yet it added 25% to Claude Sonnet 5.5's cost and 12% to Claude Haiku 5.5's with no gain beyond noise. The number to track on your own workload with the beta advisor tool is therefore the consult rate.